**I assumed Claude's sensitive-content check means nothing can leak into a channel that my coworkers shouldn't see. Is that so?**

It isn't. When Claude Tag works with your personal connectors (tools on your own claude.ai account) in a Slack channel, the check on results is a screen and offers no guarantee. It also has a specific blind spot: it takes no account of whether the others in the channel have the access you have. Something you can open and they can't isn't held for that reason alone. For a sensitive topic, pick **Allow with review** on Claude's prompt, which puts every result in front of you before it posts. Apply your own judgment, too, about which material belongs in a shared channel.